**Q: What does the Medidata connector for Claude cover? Everything in Medidata?**

Not everything. The Medidata connector in Claude supports two key use cases:

- **Site Ranking**, which ranks clinical trial sites by predicted enrollment rate to inform site selection during protocol or study planning.
- **Platform Help**, which gives Claude access to Medidata's Knowledge Hub, the documentation and FAQs on Medidata's products.

Access differs between them. Every Medidata platform user can use Platform Help, while Site Ranking is limited to subscribed customers of Medidata's Intelligent Trials/Study Feasibility application. Medidata plans to keep adding functionality to the connector regularly, so the list of supported use cases is expected to grow beyond these two.